**Range reads and hierarchical listing for MCP resources**

Range reads and hierarchical listing would make Model Context Protocol (MCP) resources behave more like a filesystem. Both are in progress alongside scoped file operations, as noted in the roadmap dated 2026-11-16. A contributor interested in any of these three topics should look to the File Uploads Working Group, which carries the effort forward. The roadmap places it under Improved Primitives and cautions generally that priorities may shift and items may be deferred or delivered in another form.